**Q: I manage our Claude Console org and saw a setting for user feedback. I assumed that meant comments my developers send to me as the Admin. Is that what it controls?**

No, the setting isn't about feedback addressed to you. In Claude Console, the user feedback that an Admin manages is the thumbs up / thumbs down feedback submitted by members of your organization, and Anthropic is the recipient of that feedback. When you change the feedback switch, you are deciding whether your members can send those thumbs up / thumbs down ratings to Anthropic. The switch sits under Usage data and feedback on the Data retention page (platform.claude.com/settings/privacy).